Suppose a Claude API request reads nothing from the cache, produces part of an answer and is then refused. A token from that refusal allows a fallback model to carry on from the partial output, but no credit is applied. Should the fallback model also refuse, its response may hold a fresh token. Both refusals report it in `stop_details.fallback_credit_token`, a field of the fallback credit beta.